Out of habit, Tomasz names things after their web addresses. He is registering his dental supply shop's agent platform in Keycloak and is about to paste its address into the ID field. The platform is a self-hosted Claude Managed Agents deployment, and he has already added it to the realm as a **JWT Authorization Grant** identity provider so that Keycloak can accept the workload authorization grants it signs.

The habit has to go here: the client's ID must not be the deployment's issuer URL. After choosing another ID, he turns **Client authentication** on, makes **JWT Authorization Grant** the client's only flow, and allows the identity provider that he added.

Two tabs cover how the client proves itself. On **Credentials**, he selects **Signed JWT**. On **Keys**, he imports the deployment's key set as a **JSON Web Key Set**. The **Client scopes** and **Advanced** tabs need their own changes afterward.